**I've set up a fair number of integrations, and I believe Ask Analytics only reads from Rystad and can't change anything in my account. Can you confirm?**

Confirmed. The Claude marketplace listing for Ask Analytics, the connector between Claude and Rystad Energy's analytics library, states: "The connector is read-only and never modifies data in your Rystad account." What it does is retrieval. It finds relevant documents and returns their key content and metadata, and it reports when the library was last synced. Its two tools are `get_relevant_documents` and `get_latest_sync_date`.